A vendor of library-catalogue software installs its product in whichever cloud each customer already pays for. One release must bring all of them to Claude Opus 5.6, and the release engineer wants to know what differs by cloud.

Each platform has its own step for Messages API code:

* **Amazon Bedrock:** check the endpoint and the regional prefix, whichever model you are coming from.
* **Microsoft Foundry:** create a deployment hosted on Anthropic, again from any starting model.
* **Claude Models on Google Cloud (Google managed):** use a global or multi-region endpoint when you are coming from Claude Opus 4.6, Claude Opus 4.5, or Claude Opus 4.1.

One university library still runs Claude Opus 4.5 on Google Cloud, so its installation needs the endpoint step. Before any of this, the engineer checks that each platform offers Claude Opus 5.6.